A karaoke app's container image sets a long token in an environment variable, left over from a lyric-tagging feature built on Claude in Amazon Bedrock (`bedrock-mantle`). The developer adds a playlist-building agent to the same image and expects that token to authenticate it too.

It won't. Claude Managed Agents on Amazon Bedrock (beta) does not accept the bearer tokens used with `bedrock-mantle`. Its requests are signed with AWS credentials, and those should be an IAM role's credentials.

So the agent's process needs two changes. It must have the role's credentials available, which the SDK client finds through the default AWS credential chain. It also needs the bearer-token variable removed, so that the client signs requests with the AWS credentials:

```bash
unset AWS_BEARER_TOKEN_BEDROCK
```

If the lyric tagger still depends on the token, the developer can unset it only in the environment that runs the agent.